Professor Joseph Powell of the Garvan Institute of Medical Research described Claude's role in his team's work in Anthropic's customer Q&A. He said the team was using Claude to accelerate how it takes its genetic findings, identifies and informs experiments, and designs new treatments for the targets it has discovered. Powell called the result "a dramatic speed-up in the time it takes to go from a genetic signal to a potential therapy."